**Asking about tables, metrics and gotchas for one domain**

To learn a domain's tables, its key metrics and its special filters, Claude is told to put three questions to the analyst. Tables are covered by "What tables are used for [domain] analysis?", metrics by "What are the key metrics for [domain]?", and exclusions and pitfalls by "Any special filters or gotchas for [domain] data?" These questions belong to Targeted Discovery, a step of Iteration Mode (the mode that improves an existing data skill) in data-context-extractor, from the data plugin in Anthropic's anthropics/knowledge-work-plugins repository.